A CSV export, a pasted email, an uploaded PDF or an ordinary conversation gives Claude enough to run any of these skills, even for an owner who has not yet connected a single tool. Linking tools through connectors adds depth, but it remains optional. Anthropic makes this claim for every skill in its Small Business plugin, without exception.